**Code walkthrough: three questions to ask before a streamed write touches disk**

This handler belongs to a manual `client.messages.stream(...)` loop in the Anthropic Python SDK. The `write_file` tool uses `"eager_input_streaming": True`, so inputs reach the client without server validation. `run_tool` is the application's own dispatcher and `tool_uses` is the list of `tool_use` blocks in `response.content`.

**Is the call complete?** When the token limit cuts off a tool call, the SDK still yields a valid-looking partial object. Only the stop reason reveals the truncation, and the answer is a new attempt with more room.

```python
if response.stop_reason == "max_tokens":
    raise RuntimeError("tool input truncated; retry with a higher max_tokens")
```

**Is it the right shape?** Malformed JSON, such as a string with an unescaped inner quote, can pass through the tolerant parser as a silently shortened or mistyped value. With `args = block.input`, require `isinstance(args, dict)` and a `str` for both `path` and `contents`, and don't run the tool otherwise.

**Does it point somewhere allowed?** A string such as `../outside.txt` passes the shape check, because schema validation says nothing about location. The path is model output and can't be trusted.

```python
ROOT = Path.cwd().resolve()

target = (ROOT / args["path"]).resolve()
if not target.is_relative_to(ROOT):
    tool_results.append({"type": "tool_result", "tool_use_id": block.id, "is_error": True,
                         "content": "path escapes the project root"})
    continue
tool_results.append({"type": "tool_result", "tool_use_id": block.id,
                     "content": run_tool(block.name, {**args, "path": str(target)})})
```

Resolving before comparing lets one test reject escapes through `..`, absolute paths and symlinks. A rejected call gets an error `tool_result` and no write occurs. An accepted call is executed with `str(target)`, the path that was checked, and the raw `args["path"]` is never passed to the tool.